**Q: I'm new to administering Plugins for our organization. Is there a Claude API call that shows me which marketplaces exist, and will it include the ones individual people made for themselves?**

Yes, the List Plugin Marketplaces endpoint does this. A plugin marketplace is the place that Plugins live in, and the call is:

```
GET /v1/organizations/plugin_marketplaces
```

The list covers two kinds of marketplace: the organization's own, and the personal ones belonging to its members. Results come back newest first. If you later want a single marketplace instead of the whole list, the Claude API has a separate Get Plugin Marketplace endpoint that retrieves one by its ID.